An email from Anthropic gives a wedding-planning platform a later date for one specific Claude model. The team lead reads it as breathing room for the whole project of offering planners no-retention handling, and moves everything to that date.

The email is narrower than that. For zero data retention (ZDR) offered to end customers, the default deadline is to complete the setup steps before offering an end customer ZDR on the covered models. When Anthropic has given a company a later date for a specific model, the steps for that model are due by that date instead. Other covered models keep the default rule.

The later date also might not apply to the terms, which the company might need to accept before it. The lead should put acceptance on the calendar as its own item.